`partial_key_hint` is a field of the `APIKey` object returned by the Claude API's Enable API Key endpoint, `POST /v1/organizations/api_keys/{api_key_id}/enable`, which turns a disabled API key back on. The example response uses it to show the key in abbreviated form, with an ellipsis in the middle:

```json
"partial_key_hint": "sk-ant-api03-R2D...igAA"
```